Marcus, a backend developer, volunteered to run this sprint's retrospective. He wants Claude Cowork to prepare it along with notes for the next on-call engineer, but his company's admin manages plugins, and the Engineering plugin with its `/tech-debt` and `/standup` skills isn't available to him yet. He assumes he has to wait.

He can go ahead today. The Engineering plugin is optional for the sprint retro and on-call handoff workflow in Claude Cowork, and a plain prompt works without it. Marcus skips the plugin step, adds connectors for Linear and Slack, and sets a working folder that holds the team's retro template. He then asks Claude in ordinary words to read the just-closed Linear cycle and two weeks of the team and on-call channels, and to write the sprint retro and a separate on-call handoff.